Mounted memory stores keep working in Claude Managed Agents (beta) cloud sandboxes with `limited` networking. The Claude API does restrict memory store operations from these sandboxes: an API call to delete a memory store, for example, fails with a key from any organization. Those memory store restrictions apply only to Claude API calls, so a mounted store is outside their scope.